A name, a description, a schema for the inputs and a permission policy together describe a tool that your own code runs for a Claude Managed Agents agent. In the object below, the input is a required string called `city`, and the `auto` policy is set in `permission_policy`, a sibling of `input_schema`. Placed in the agent's `tools` array with `"type": "custom"`, the object defines a custom tool.

```json
{
  "type": "custom",
  "name": "get_weather",
  "description": "Fetch current weather for a city.",
  "input_schema": {
    "type": "object",
    "properties": {
      "city": { "type": "string", "description": "City name" }
    },
    "required": ["city"]
  },
  "permission_policy": { "type": "auto" }
}
```